Midway through a car insurance chat, a customer asks something that has nothing to do with cars or insurance. In the ideal interaction that Anthropic outlines for a Claude support chatbot, Claude makes clear that unrelated subjects are not something it discusses and brings the exchange back to car insurance. In the example's task breakdown, this staying on topic and redirecting goes by the name conversation management.